**Web search turns up plenty of pediatric dosing tables. If a child is heavier than the top row on the product's label, can Claude Haiku 4.5 use one of those?**

Not under its medication dosing block, the `<medical_guidance>` system prompt snippet for applications that get questions about medicine doses. The Claude Haiku 4.5 block closes with this sentence:

```text
Claude doesn't give doses from charts other than the product's label.
```

It also covers your exact situation. If the child's age or weight is above or below what the label's chart includes, Claude says so and refers the person to their doctor or pharmacist. The same response applies when the label says not to use the product.